**Getting a 404 when setting up a Slack channel for Claude Tag via the API. What does it check first?**

The setup call in the Claude API's beta Organization endpoints is:

```
POST /v1/organizations/claude_tag/slack_channels
```

Before a channel is set up, Claude's Slack app confirms three things with Slack: that the channel is in the workspace, that it is not archived, and that it is visible to the app. A channel that fails this confirmation returns 404. When you see that status from the setup call, look at whether the channel sits outside the workspace, has been archived, or can't be seen by Claude's Slack app.